**Q: Our users hate logging in again. Couldn't MCP just say that every client always gets a refresh token?**

The authors of SEP-2207 weighed that idea and rejected it. In this Final Model Context Protocol (MCP) proposal, created on 2026-02-04, always issuing refresh tokens was ruled out for two reasons: it ignores client capabilities, and it ignores the security policies of the Authorization Server, the party that issues tokens. Some clients cannot store a refresh token securely or have no way to use one. The accepted design instead has capable clients advertise `refresh_token` in their `grant_types` metadata and optionally request the `offline_access` scope where the server lists it, while the server makes the final decision. For authoritative requirements today, consult the current MCP specification.